**Tools for a Claude Code subagent that fixes bugs**

Repairing a bug means changing code, so Anthropic's bug-fixing example for Claude Code is granted the Edit tool alongside its tools for investigation. Compare the `tools` lines of two example subagents:

```yaml
# code-reviewer
tools: Read, Grep, Glob, Bash
```

```yaml
# debugger
tools: Read, Edit, Bash, Grep, Glob
```

Only the second list contains Edit. It belongs to the `debugger` subagent, whose job covers diagnosing a problem and implementing the fix.